A volunteer who coordinates a neighbourhood food bank keeps learning about shortages only once the shelves are empty. He has drafted a plan for tracking stock and wants a blunt opinion of it, with attention to what would tell him sooner.

What If the Lookout Built This, a plugin in the Claude marketplace by Lex from SigmaStudioz, is described for this kind of request. According to its listing, the plugin finds "the early-warning signal before the damage lands" and gives "a plain-verdict review". The listing ties that review to a particular request: it comes when the user asks to have the Lookout take a look. The coordinator would add the plugin with the listing's "Add to Claude" link, share his stock-tracking plan, and ask to have the Lookout take a look at it.